**Talk script: what a Claude Fable model bought on three benchmarks**

"I want to show three of Anthropic's measurements of a Fable model against Claude Opus 5.5, because they give three different answers.

First, an internal agentic-coding benchmark. Both models ran at `medium` effort, which is the default for Opus 5.5. Claude Fable 5.2 scored 88.9% in a single run and cost $1.34 USD per attempt. Opus 5.5 scored 86.6% at $0.84 USD per attempt. Here the higher price came with a higher score.

Second, Anthropic's SWE-bench Pro subset, whose scores don't compare to the public leaderboard. This one uses the older Claude Fable 5.1. At its default `high`, it solved 92.3% in a single run, at $1.19 USD per solved task. Opus 5.5 at its default `medium` solved 92.8% at $0.22 USD, about a fifth as much. The two scores match inside run-to-run noise. Both models largely saturate that subset, so the extra spend had little room to show anything.

Third, research. Take the 44 DeepResearch Bench II tasks scored for every model, at default effort on the Messages API. Fable 5.2 cost 2.9 times as much as Opus 5.5 and scored 1.9 points lower. It cost 4.3 times as much as Claude Sonnet 5.5 with no measurable gain.

So when does Fable 5.2 fit? It is intended for demanding reasoning and long-horizon agentic work, and for cases where your evals on the newest Opus model at higher effort still fall short. If that describes your workload, first check the model's data retention requirements, because Fable 5.2 has them. Then measure what it buys on your own tasks."